**Can one session draw on a personal vault and a team vault together? And does the order I list them in matter?**

Yes to both. A Claude Managed Agents (beta) session references vaults, which are stored collections of credentials, through the `vault_ids` list passed at session creation. In Python:

```python
session = client.beta.sessions.create(
    agent=agent.id,
    environment_id=environment.id,
    vault_ids=[personal_vault.id, team_vault.id],
)
```

With a single vault, the argument is `vault_ids=[vault.id]`. Order comes into play when more than one listed vault holds a matching credential: the first vault with a match is used. In the example, a credential in `personal_vault` wins over a matching one in `team_vault`, and swapping the two IDs reverses the result.